`org_config_required_unavailable` and `org_config_refused` are `startup_failure_reason` values in the TypeScript Agent SDK, both requiring v0.3.293 or later. The field says why Claude Code refused to start. `org_config_required_unavailable` means the session needs the organization's policies and managed settings before starting and they couldn't be loaded, for example because of a network failure or an Anthropic server error. `org_config_refused` means Anthropic refused to provide them for this sign-in, for example because the sign-in expired or was revoked, or the organization doesn't allow Claude Code for this account.